Org architecture is a choice an enterprise makes before deploying Claude Cowork. There are three options: a single org with role-based access controls (RBAC) and groups, parent-child, or multiple parents. The choice rests on how many identity providers the enterprise has and how much data isolation it needs. It shapes every later setup step and is challenging to change afterward.